A real-estate briefing agent on Claude Managed Agents queries an MCP tool, gets back listing links, and then fails to open any of them with `url_not_in_prior_context`. The behavior dates from October 7, 2026, when, to reduce the risk of data exfiltration, the Managed Agents `web_fetch` tool began fetching only URLs that had already appeared in the session.

Qualifying places include the text of a user message, a `web_search` result, and a page that `web_fetch` returned earlier. A URL does not count if it appears only in Claude's own output, the agent's system prompt, an attached document, or the output of a tool such as `bash`, `read`, or an MCP tool. In those cases the agent receives the error result. To let the agent open the listings, the application sends the URLs in the text of a `user.message` event.